**A jump in cache writes traced to two failed refreshes**

One Claude Sonnet 5.5 session in Anthropic's cache duration test wrote 214,000 tokens to the prompt cache, where comparable sessions wrote 80,000 to 85,000. Its bill was 38% above that of the same run's session on the 1-hour setting. The 5-minute cache had expired before two turns of the triage job, which paused 6 minutes before each turn. The cause was that 2 of 39 keep-alive requests, the calls sent to refresh that cache, had timed out.